The owner of a yoga studio forwards a complaint to her contract developer: during live classes, the instructor's picture shows glitches and looks ripped across the middle. The class app is built on the Zoom Video SDK for Windows.

According to the video-sdk/windows skill in the partner-built Zoom plugin for Claude (anthropics/knowledge-work-plugins), artifacts or tearing come from using the Raw Data Pipe, and the solution is to switch to the Canvas API. These are the SDK's two rendering approaches, compared in the skill's guide `concepts/canvas-vs-raw-data.md`. With the Canvas API, the app gets the user's video canvas and subscribes it to a window handle, as the skill's example does:

```cpp
IZoomVideoSDKCanvas* canvas = user->GetVideoCanvas();
if (canvas) {
    ZoomVideoSDKErrors ret = canvas->subscribeWithView(
        videoWindow_,
        ZoomVideoSDKVideoAspect_PanAndScan,
        ZoomVideoSDKResolution_Auto
    );
}
```

In this code, `videoWindow_` is the HWND that displays the video, and a result of `ZoomVideoSDKErrors_Success` means the subscription worked.